# Worked example: a pip-only scvi-tools setup on two machines

Suppose a researcher has a Windows laptop with no GPU and a Linux workstation with one, and wants scvi-tools on both without Conda. The commands come from `environment_setup.md`, the environment reference of the scvi-tools skill in Anthropic's Bio-Research plugin.

**The laptop.** She creates a virtual environment, activates it with the Windows command, and installs scvi-tools and scanpy. With no GPU present, she chooses the CPU-only PyTorch command.

```bash
python -m venv scvi-env
scvi-env\Scripts\activate
pip install scvi-tools scanpy
pip install torch --index-url https://download.pytorch.org/whl/cpu
```

If `import scvi` fails because dependencies are missing, the listed fix is `pip install scvi-tools[all]`.

**The workstation.** Creation and installation are the same, but on Linux or Mac the activation command is `source scvi-env/bin/activate`. She checks the CUDA version with `nvidia-smi` and `nvcc --version` and finds CUDA 12.1, so her index URL ends in `cu121`. For CUDA 11.8 it would end in `cu118`.

```bash
pip install torch --index-url https://download.pytorch.org/whl/cu121
```

Three GPU issues could still appear. A `Version mismatch` means that PyTorch and CUDA are incompatible, and the remedy is to reinstall PyTorch with the correct CUDA version. `No GPU detected` is attributed to CUDA not being installed, so she would install a CUDA toolkit matching PyTorch. `CUDA out of memory` means that GPU memory is exhausted, and she would reduce batch_size or use a smaller model.

**Notebooks.** On each machine she registers a Jupyter kernel named `scvi-env` with the display name "scvi-tools", then adds matplotlib and seaborn for interactive plots.

```bash
pip install ipykernel
python -m ipykernel install --user --name scvi-env --display-name "scvi-tools"
pip install matplotlib seaborn
```